A school-bus routing assistant files notes by route in a Claude Managed Agents memory store. Its folder browser was written loosely: it sends part of a folder name as a filter and asks for three levels at once. After the team switched to the `agent-memory-2026-07-22` beta header, the three-level request began failing with a `400` error.

The header, introduced on July 2, 2026, tightened both parameters on `GET /v1/memory_stores/{memory_store_id}/memories`. `depth` accepted only `0`, `1`, or being omitted, and any other value returned `400`. `path_prefix` had to end with `/` and matched whole path segments instead of a substring.

A request within the rules names a complete folder, ends it with a slash, and uses an allowed depth:

```
GET /v1/memory_stores/{memory_store_id}/memories?path_prefix=routes/&depth=1
anthropic-beta: agent-memory-2026-07-22
```